**Q: Slow custom tool, Claude Messages API. How do I say "not done yet" and return the output later?**

Use async tools, a Claude API feature for Claude Opus 4.8 and newer models. When Claude calls a tool that you defined, your app answers with a tool result (a `tool_result`) that carries this marker:

```json
"status": "running"
```

That reply tells Claude the tool hasn't finished, so Claude can carry on with other work, such as making its next tool call. Once your tool completes, your app sends the final result in a later message. The exchange therefore has two steps on your side: the running result first, and the real output afterward. This pattern isn't available in batch requests, or to some organizations and platforms.